Henrik's robotics monitoring service is written in Python on Trio, an asynchronous library that is an alternative to asyncio. He wants to add a Claude agent and has sketched a bridge that would run a separate asyncio loop just for it, assuming that Anthropic's library is tied to asyncio.

A very early release changed that. Version 0.0.17 of the Python Claude Code SDK, renamed the Claude Agent SDK in version 0.1.0, removed the dependency on asyncio for compatibility with Trio. Henrik checks that his installed version is 0.0.17 or later and tries the SDK from his Trio code before building any bridge. If he uses `ClaudeSDKClient`, the class for bidirectional streaming conversation, he keeps it in one async context, because from 0.0.22 it could no longer be run in different ones.